Create-or-link, the fifth step of Sign in with Claude (a beta service), works differently when a user who is already logged in adds Claude as a login method. The app doesn't search accounts by email, since it knows which account is being linked. It takes the `sub` claim, an identifier that stays the same each time a person signs in to one OAuth app, from the validated ID token and saves it on that account. If another account already carries the same `sub`, the app displays an error and links nothing.